Large losses in quality are possible in exchange for a shorter Claude API task when the model's thinking tokens are removed entirely. Some models respond by writing their reasoning into the visible reply, so output tokens need watching as well. The task usually does get shorter, but this is the steepest capability trade among the latency levers. The lever is turning thinking off, which some Claude models accept and others reject.